The local session endpoints of the Claude Enterprise Compliance API have a short processing delay. New sessions, and new messages within sessions, show up in results only after that delay, which is typically a matter of minutes. A session on a user's machine that cannot be found right after it begins has therefore not necessarily gone uncaptured.